One breakpoint on the system block, plus one on the latest user turn and one on the user turn before it: that is the layout of explicit cache breakpoints in the code behind Anthropic's prompt caching measurements for the Claude API. A breakpoint marks the end of a stretch of the request to be cached. That layout came from the Claude API skill, a part of Claude Code that adds caching to an integration from the prompt `/claude-api add prompt caching to this integration`.